Two resume requests exist for a Claude API response whose server-executed call, such as a web fetch, has not run yet. One repeats the assistant's content exactly as received; it fits responses marked `stop_reason: "pause_turn"`, except that a request enabling the Resumable Messages beta continues with its resumption token. The other adds a user message carrying the output of tools your code ran, as `tool_result` blocks; it fits `stop_reason: "tool_use"`. Whichever you send, the waiting `server_tool_use` call is executed by the API as that request begins.